**Server tools or MCP tools that never ran**

A Claude API response can end before server tools or MCP tools run, carrying the stop reason `schema_enforcement_failed`. This can happen after a call under strict tool use (`strict: true`, which enforces a tool's `input_schema`) fails its schema or names a client tool that the request lacks. The outcome applies to requests governed by Inference hooks, and the calls in the stopped response should not be run.